`Your account is on hold` in Claude Code doesn't go away if you sign in again with the same account. The hold, a suspension, sits on the Claude account itself, so a fresh login changes nothing. You can still work while it's being resolved if you have a credential the hold doesn't affect: run `/login` with a different Claude account, or put an unaffected API key in `ANTHROPIC_API_KEY`.